The `attachments` field of a hillclimb `Turn` (one transcript entry in state schema v2) is optional and typed `Attachment[]`. It lists artifacts that were produced or consumed at that particular turn, with files the model wrote and generated plots as typical cases. The report draws them below the turn's content.

```json
{
  "role": "assistant",
  "content": "Here is the chart.",
  "attachments": [{ "kind": "image", "ref": "plot.png", "alt": "Generated plot" }]
}
```

Each `Attachment` points to its artifact through `ref`, which is a path relative to the flow root, a `data:` URI or a URL.